Kofi, who builds an inventory app for his family's shop, said no to a permission prompt that he didn't understand. Claude's turn ended, and it never came back to his pull request.

Claude Code had been running a watch, its ongoing work on a pull request after `/ship`'s review or `/steward`. Claude's messages call that work a check-in. When the `Stopped watching` line's reason is `Claude's last turn` or `the watch had no next check-in set`, Claude didn't set a next check-in during its last turn. A declined permission prompt can cause this, and so can a turn that ends in an error.

If the line says `Fix that first`, Kofi fixes the error shown above it. Then he types the command that the line gives. Before v2.1.339 the line says `the watch stalled`, and before v2.1.331, `no next check-in was set`.